The managed settings that connect the standalone Claude Code command-line tool to Claude for Government hold the gateway address, and they also turn off the tool's background connections before sign-in. Three such connections are turned off: release notes, update checks, and the official plugin marketplace. This describes the standalone tool signing in through Claude for Government, as distinct from Code sessions inside Claude Desktop.